# Design note: gating tool features with Claude Models API capabilities

**Goal.** An agent service offers web search, code execution and async tools, and enables each according to the selected model's `capabilities` object from the Models API.

**Server tools.** The `server_tools` capability describes two tools: web search and code execution. Web fetch and other server tools fall outside it. The service gates each tool on its own flag, `server_tools.web_search.supported` or `server_tools.code_execution.supported`. The umbrella flag `server_tools.supported` is too coarse for that, because one accepted tool out of the two is enough to make it `true`. The per-tool flags have a limit as well: `true` means that the model accepts one or more versions of the tool, which may not be all versions.

**Async tools.** With async tools, the service responds to a slow tool call immediately and sends the result afterward. The gate is `async_tools.supported`. When it is `false`, the service must leave out both the `wait_20261101` tool and any `tool_result` block with `status: "running"`, as either one produces a 400 error.

**Failures that pass the gates.** The service still handles request errors, for these reasons:

- Organization settings can make a supported server tool fail, as happens when an administrator has disabled web search.
- An async request on a supporting model can be rejected because the call is one that can't be async.
- An async request can also be rejected when the organization has HIPAA readiness enabled.

**Decision.** A `false` flag hides the feature in the interface. A `true` flag shows it, and any later rejection is reported to the user.